The saas-msa-review skill in Anthropic's claude-for-legal repository rates each SaaS finding on both legal risk and business friction. It says data-exit, auto-renewal and price-escalation findings are the most likely to be 🟢 on legal risk (Low) and 🔴 on business friction (Blocks deals, the top level). In such cases the clause is enforceable, but it is the reason a customer can't leave or a renewal surprises finance. Claude is told to surface these findings at their business-friction severity, not their legal one.